**Omitting a required field from an MCP request**

When a client leaves the protocol version, the client info or the client capabilities out of a request's `_meta`, the stateless Model Context Protocol (MCP) design in SEP-2575 (2025-06-18) treats the request as malformed. One missing field is enough, and the server has no discretion to process the request anyway. An HTTP client sees `400 Bad Request`, and on any transport the rejection uses the error `INVALID_PARAMS`. The optional log level field does not trigger this. For present-day requirements, use the current specification rather than this Final proposal.